Before approving an agent project, an engineering manager named Rosa wants to know how many tokens one step uses when Claude asks for a batch of lookups. Her team has been guessing from character counts.

Each Claude API response reports its own usage, split into input tokens (`input_tokens`) and output tokens (`output_tokens`). The Claude Cookbook's Programmatic Tool Calling tutorial gives a reference point from its traditional tool-calling run (November 24, 2025, `claude-sonnet-4-6`). The response that issued eight `get_expenses` calls used 2,473 input tokens and 497 output tokens, 2,970 in total. That figure covers the step that requested the calls, before their results were returned; the following request used 51,744 input tokens.

Rosa's team can measure the whole run as the tutorial's Python agent did, adding usage after every `client.beta.messages.create` call, with `total_tokens` starting at 0:

```python
total_tokens += response.usage.input_tokens + response.usage.output_tokens
```